A Python `for` loop over a Workload Identity Federation (WIF) list result makes the Anthropic SDK request further pages from the Claude Admin API as the loop needs them. The `ant` CLI fetches pages on demand too. Each other SDK has its counterpart: `for await` (TypeScript), `Paginate()` (C#), `ListAutoPaging()` (Go), `autoPager()` (Java), `pagingEachItem()` (PHP), `auto_paging_each` (Ruby) and `auto_pager()` (Rust).

```python
client = anthropic.Anthropic()

for rule in client.organization.federation.rules.list():
    print(f"{rule.id}: {rule.name}")
```